Hannah's son is about to start a nursing program, and he says learning about AI is pointless because it has nothing to do with this year's classes. She would like to point him to something that looks further ahead than the next exam.

The course AI Fluency for Students on Claude Academy is built with that longer view. Its aim is to prepare students for a future in which AI fluency is essential. The course uses the term AI Fluency to mean using AI effectively, efficiently, ethically, and safely.

A good first step for him is the opening lesson, "Welcome to AI Fluency for students." One of its goals is that learners can explain why AI Fluency is an essential skill for students, which answers his objection directly. Later, the course also explores AI as a career planning tool.